**Preparing a Linux or WSL2 machine to sandbox Claude Code commands**

Before Claude Code can restrict the write locations and network connections of its shell commands on Linux or WSL2, two programs have to be present. They are bubblewrap and socat, the prerequisites of Bash sandboxing on those platforms. Debian and Ubuntu users get them with `sudo apt-get install bubblewrap socat` and then restart Claude Code. If bubblewrap doesn't start on an Ubuntu system, AppArmor can be the cause.